Sixteen people supporting 17 million users was the scale of one AI presentation company when Anthropic wrote a customer story about it. At that point, well over half of the AI features in the company's product were powered by Claude. The company was Gamma, founded in 2020, whose app had gone viral after its launch in March 2023.